**I chose the key for my Claude workspace and hit Save. Is it attached now, or is there more?**

There's one more confirmation. Attaching a customer-managed encryption key (CMEK) to a Claude Platform workspace happens on the Data retention page of the Claude Console, in this order:

1. Select the workspace in the dropdown menu at the top.
2. Choose the key under **Encryption key** and click **Save**.
3. Select the checkbox stating that you have read the CMEK documentation, then click **Confirm**.

The change is confirmed when **Workspace settings updated.** appears. Double-check the workspace and the key before confirming, because the attachment can't be undone: the key can't be taken off the workspace or swapped for another. If the key is later deleted, Anthropic can't recover the data it protects.